**Starting a custom tool without pausing the stream reader**

A slow custom tool shouldn't stop a client from reading events. In Claude Managed Agents (beta) with async tools turned on, the agent can go on working during the call, so the client starts an allowed tool and returns straight to the stream. When the tool is done, its output goes back in a `user.custom_tool_result` event. The trigger for all of this is the `agent.custom_tool_use` event, provided the call is allowed.